# How to connect the four supported systems in Claude for Manufacturing

Claude for Manufacturing is a plugin of skills for plant work such as quoting jobs and diagnosing breakdowns. It works with four systems once they are connected, and these are called its supported connectors. The steps below are the ones documented in `known-systems.md`, a reference file of the plugin's `custom-connector` skill.

**1. Microsoft 365.** Go to Claude's connector settings and enable the Microsoft 365 connector. This connection covers documents, mail and the export folder.

**2. Oracle NetSuite.** In the same connector settings, enable the Oracle NetSuite connector. It can both read and write. You have no account ID to enter, because the sign-in picks your account.

**3. Infor M3.** Ask your company's Infor administrator for the address of the company's Infor M3 MCP server, the server through which Claude reaches M3. Add that server as a custom connector in Claude's connector settings, using the address you were given. The plugin only reads from it.

**4. Autodesk Fusion.** This step is done in the Fusion **desktop** app. Open *Preferences → General → API* and enable **Fusion MCP Server**. The server runs locally on your own machine, and it needs Fusion to be open with a document.

Fusion has one conditional extra step. Fusion MCP Server uses port 27182 unless someone has changed it. If you did change the port, set `FUSION_MCP_PORT`.

Three of the four systems are therefore set up in Claude's connector settings: two by enabling a connector, and one by adding a custom connector with an address from an administrator. Autodesk Fusion is the one that is switched on inside the vendor's own application.